An administrator preparing a rollout of Claude Enterprise can find a course on that subject on Claude Academy, in the "Learn the products" group. It runs 2.5 hr across 14 lessons, has a single quiz, and carries a completion badge. Its full title is "Deploying Claude Enterprise with confidence: The five decisions that shape your rollout".